An insurance agent named Rosa wants a small app that prepares renewal emails as unsent messages in her Zoom Mail account, lets her edit or discard them, and sends the ones she approves. Her nephew, who is building it, needs the permissions for the Drafts endpoints.

According to the granular scopes reference in the Zoom plugin for Claude, in Anthropic's knowledge-work-plugins repository, each endpoint has its own granular OAuth scope, a permission string for that call. Creating a draft uses `email:write:draft`, getting one uses `email:read:draft`, and listing the draft folder uses `email:read:list_drafts`. Updating uses `email:update:draft` and deleting uses `email:delete:draft`. Sending out a draft is listed separately as `email:write:send_draft`, so the send step has a different scope from the create step. All six are also listed with an `:admin` variant, for example `email:write:send_draft:admin`.